Skipping client authentication setup is possible in signing in with Claude (beta), but only for an app that sends no credential, which is a public client. That type can't add Linked billing. An app that wants Linked billing must have its back end authenticate it, using a signed JWT called a client assertion (`private_key_jwt`) or a client secret. The type that works this way is the confidential client.